# Design note: when Claude Code skips its first-run reachability test

Claude Code's first-run setup normally confirms that `api.anthropic.com` and `platform.claude.com` respond before it offers sign-in, and it exits with `Unable to connect to Anthropic services` if one of them doesn't. Machines configured to sign in through a gateway are treated differently, and Claude Code omits the test in the following cases.

**Managed configuration selects the gateway.** A managed settings file, MDM policy, or policy helper either sets `forceLoginMethod` to `"gateway"`, or sets `forceLoginGatewayUrl` and leaves `forceLoginMethod` unset. Under either arrangement, sign-in opens on the **Cloud gateway** screen and not on an Anthropic sign-in method. Before v2.1.247, Claude Code still ran the test under this configuration and exited with the error whenever Anthropic's endpoints were unreachable.

**Managed configuration is present but unreadable.** When the machine has managed settings that Claude Code can't read, the test is also skipped. The reason is that those unreadable settings may hold the gateway configuration.

**The user's own settings name a gateway.** On a machine that has no managed settings, the test is skipped when `~/.claude/settings.json` names a gateway with `forceLoginMethod` and `forceLoginGatewayUrl`. Before v2.1.295, Claude Code ran the test in this case.

The managed and personal cases differ in two respects. Managed configuration can trigger the skip with `forceLoginGatewayUrl` alone, while the personal case involves both settings. The personal case also applies only where no managed settings exist on the machine.